**Q: I figured the `claude-api` skill was just install instructions and a quick start. Can it help with cost and caching on the Messages API too?**

It goes well past setup. Installation, quick start, common patterns and error handling for your language's SDK are included, and so are these Messages API topics:

- **Cost:** offline batch processing at 50 percent cost, plus current model IDs, context window sizes and pricing
- **Prompt caching:** prefix-stability design, breakpoint placement and an audit for silent invalidators
- **Tool use:** function-calling concepts and language-specific examples, including the beta tool runner where available
- **Streaming:** patterns for chat UIs and incremental display
- **Pitfalls:** detailed guidance on avoiding frequent integration mistakes

The skill is an open-source Agent Skill, and it comes bundled with Claude Code.